Some potential support tickets never reach a routing system, Claude-based or not, because self-service options resolve them first. A larger share of such cases signals that triage ahead of routing is working well. The goal is for 20–30 percent of potential tickets to end this way, and top performers reach 40 percent or more. That percentage is called the self-service deflection rate.